The Rebalance Rationale Memo template in Anthropic's Claude for Financial Advisors plugin is organized under eight headings:

1. Client Objective & IPS Reference
2. Trigger for Action
3. Adjustments & Rationale
4. Tax & Cost Considerations
5. Alternatives Considered
6. Client Restrictions Honored
6a. Open Data-Quality Items
7. Approval

IPS stands for investment policy statement. The numbering ends at 7 because Open Data-Quality Items is labeled 6a rather than given a whole number.